Acknowledging a customer's bug report means thanking them and recognizing the effect on their team, in wording such as:

```
Thank you for reporting this — I can see how [specific impact] would be
frustrating for your team.
```

The message next confirms that the issue went to engineering at a given priority level. Three bullets cover what's happening, the cause if known and a workaround if available, followed by a promise to send a resolution timeline by a specific date or time. Anthropic's customer-support plugin supplies this as the "Acknowledging a Bug Report" template in its `/draft-response` skill, with bracketed placeholders to fill in.